`session.error` is the event through which a Claude Managed Agents session reports errors. It appears in the session's event stream. Errors are not expressed as a status value: the session status has only four possible values, `rescheduling`, `running`, `idle` and `terminated`, and none of them is an error status. A client that wants to see errors looks for this event type.